**SEP-2549 and cross-page consistency**

SEP-2549, the Model Context Protocol (MCP) proposal "TTL for List Results" (created 2026-04-09, Final), gives no cross-page consistency guarantee for paginated list results, which are those that include `nextCursor`. If the underlying data changes between page fetches, clients may observe duplicates or gaps, the same trade-off that applies to paginated HTTP APIs. A client that requires a consistent snapshot of the full list SHOULD re-fetch from the beginning, without a cursor. Later protocol changes are recorded in the current MCP specification.